An architecture firm reviews floor plans in calls run from its own Windows app. Partners want a trimmed toolbar, the ability to sketch on a shared plan, and a way to take over a colleague's shared drawing. Aisha, who maintains the app, has to map each wish to the right object.

The Zoom Meeting SDK places these in Windows-only controllers, per the Zoom plugin's singleton hierarchy guide:

- `IMeetingUIController`, via `GetUIController()`, handles SDK UI window control and toolbar customization.
- `IAnnotationController`, via `GetAnnotationController()`, handles drawing and annotation on shared content.
- `IMeetingRemoteController`, via `GetMeetingRemoteController()`, handles remote control of shared content.
- `IMeetingIndicatorController`, via `GetMeetingIndicatorController()`, handles UI indicators and status.

The first two getters have no "Meeting" in their names:

```cpp
IMeetingUIController* uiCtrl = meetingService->GetUIController();
IAnnotationController* annotationCtrl = meetingService->GetAnnotationController();
```

The guide groups all four under `#if defined(WIN32)`.